One extra path segment is enough to turn a thread stream request into a 404. In Claude Managed Agents (beta), the word `events` appears in the session-level stream path, `/events/stream`, but not in the thread-level one, so `/threads/{tid}/events/stream` points at nothing. A mistaken session or thread ID fails with the same status, as does a missing managed-agents beta header. When debugging, compare the URL with the correct thread path, which is `/threads/{tid}/stream` under `/v1/sessions/{sid}`.